**Seeing email sign-ins and integration connections in the Claude Compliance API**

Asking for a sign-in email and actually signing in are separate events in the compliance activity feed. The request shows up as `magic_link_login_initiated`; a successful sign-in shows up as `magic_link_login_succeeded`, and a failed attempt as `magic_link_login_failed`. A user who links up with an integration produces `integration_user_connected`, and one who drops the connection produces `integration_user_disconnected`. For example, this request lists failed magic link attempts:

```
GET /v1/compliance/activities?activity_types[]=magic_link_login_failed
```